A hobbyist developer on Claude Max notices that she barely touched the API allowance that came with her plan this month. She considers asking for its value back in cash, or saving it up for a bigger project next quarter. Neither works. The monthly API credits included with Claude Max, Ultra, and Team plans aren't purchased, so they can't be refunded. They also expire at the end of each billing cycle, so an unused amount isn't available in later months. If she wants any value from this month's included API credits, she needs to use them before the current billing cycle ends. They are distinct from usage credits, which a subscriber buys and whose balance stays on the account after cancelling.